A development coordinator at an animal rescue has been typing "Donor A" and "Donor B" into thank-you letter drafts because he assumes supporter names can never go near an AI tool. The example AI use policy in Claude Academy's nonprofit tutorial puts that work on the encouraged list: donor and supporter information, including names, contact details and giving history, can go into the organization's Claude account. The list also includes program and client data in aggregate or with identifiers removed, and internal operations such as budgets, spreadsheets, process documentation, planning and translating materials.

Two standing rules apply to everything encouraged. A person reviews the work before it leaves the organization, and staff omit names and identifiers when the task doesn't need them. Bulk donor exports, wealth screening and major-gift research on named individuals are not encouraged items; they sit in the ask-first tier.